**Q: I assumed Claude for Financial Services was a product just for big banks. Is that right?**

No, it reaches beyond banking. Claude for Financial Services is Anthropic's offering for banks, insurers, asset and wealth managers, and fintech firms. It is also more than a single application: the package brings together four things, namely Claude's models, Claude's apps, financial data plugins, and implementation support. Anthropic states that the goal is to help these firms serve clients, analyze markets, and manage risk faster. An insurer or a fintech company is therefore as much an intended customer of Claude for Financial Services as a bank is.